**What to record in a change log after an update**

*After changing a Claude workspace's rate limits, should I log the POST response or re-list the workspace?*

Log the POST response. It includes your changes even when a list request sent right afterward doesn't show them yet. The Rate Limits API returns one `workspace_rate_limit` entry, shaped like an item in the workspace list's `data` array. Its `limits` holds only the overrides left on that group: a limiter type you cleared is absent, and the array is empty once no override remains. An absent type is inherited from the organization, not unlimited. The response records what was stored, while enforcement follows within about an hour. This Admin API operation is unavailable on Claude Platform on AWS.